Sales staff at a translation-memory company are preparing demos for business customers and ask which of them will be offered an account when adding the connector in Claude.

The offer is the **Continue with Claude** dialog box from sign-up from your connector, part of the signing in with Claude beta. How the customer's organization is set up can hide it. People in a Claude Enterprise organization don't see it. Neither do members whose admin manages how they sign in to the connector.

On a Team plan, the person adding the connector for the whole organization gets no dialog box, but members see it when they first connect.

The connector's test page on claude.ai is an exception: it can display the dialog box for Enterprise accounts too. A test there with an Enterprise account therefore differs from what Enterprise users see elsewhere.